An MCP client, part of the Model Context Protocol (MCP), takes care of the message passing and protocol details whenever an application needs functionality from outside itself. Communication with MCP servers is complex, and the client hides that complexity. A developer building on MCP can therefore put their effort into application logic and still call on external tools and services through the client.